Daniel maintains a Model Context Protocol (MCP) server for a library catalogue. His team has dropped an older protocol version on purpose, and a few clients also send version strings he has never seen. For now the server answers both groups with a generic failure, and client authors email him to ask what it accepts.

The Streamable HTTP transport, revision 2026-07-28, prescribes a single response for both cases. If the server does not implement the requested protocol version, it MUST reply with `400 Bad Request` and an `UnsupportedProtocolVersionError`. It makes no difference whether the version is unknown to the server or is a known one that the server chose not to support.

That error has to list the versions the server does support. Once Daniel returns it, client authors can read the accepted versions directly from the response.